**Common mistakes: four commands that look right and aren't**

Each mistake below concerns the development Docker Compose stack of self-hosted Claude Managed Agents, which consists of a server, a PostgreSQL database and workers.

**Expecting `down` to give a clean slate.** `docker compose down --remove-orphans` removes containers and nothing more. The database stays, and so do the volumes with your sessions' files. Deleting the database needs the `-v` form.

**Stopping after `-v`.** The session volumes need their own command, run after the database is gone:

```bash
docker compose down --remove-orphans -v
docker volume rm $(docker volume ls -q --filter label=cma-server.project=cma-server)
```

Together these permanently erase agents, sessions and their files. They are also unsafe to paste unchanged when your stack has its own Compose project name. Export that name as `COMPOSE_PROJECT_NAME`, and replace `cma-server` after `project=` with it. Otherwise the data you delete can belong to another stack.

**Adding `CMA_PG_USER=cma_server` whenever Compose complains.** The error `required variable CMA_PG_USER is missing a value` has two remedies. Only a new install gets that line in `.env`, followed by `docker compose up --build -d`. When you're upgrading a stack, don't add it, and follow the upgrade fix for a missing `CMA_PG_USER`.

**Trusting `.env` to have the last word on the key.** A `failed` state on the `upstream` readiness check means the Claude API rejected your Claude API key. Correcting `ANTHROPIC_API_KEY` in `.env` may not be enough, because Compose takes the shell's value if the shell sets the same variable. Clear it first:

```bash
unset ANTHROPIC_API_KEY
docker compose up -d
```